# Self-test: streaming with the SDK tool runner

These questions cover streaming in the Claude SDKs' tool runner, the beta helper that runs tools when Claude calls them. A turn means one API call.

**1. Which SDKs can stream from the tool runner?**
Python, TypeScript, C#, Go, Java and Ruby can. The PHP tool runner does not currently stream.

**2. How does a Rust developer create a streaming runner?**
There is no such call, because the Rust SDK has no tool runner. Rust programs write the manual tool-use loop.

**3. A Python runner was built with `model="claude-opus-5-6"`, `max_tokens=1024`, `tools=[calculate_sum]`, a user message and `stream=True`. What follows?**
`for message_stream in runner:` contains `for event in message_stream:`. The call to `message_stream.get_final_message()` comes after the inner loop, and `runner.until_done()` comes after the outer loop.

**4. What are the matching statements in TypeScript?**
For a runner from `client.beta.messages.toolRunner({...})` with `stream: true`:

```typescript
for await (const messageStream of runner) {
  for await (const event of messageStream) {
    console.log("event:", event);
  }
  console.log("message:", await messageStream.finalMessage());
}
console.log(await runner);
```

**5. Which C# condition isolates streamed text from an event named `streamEvent`?**
The condition is `streamEvent.TryPickContentBlockDelta(out var deltaEvent) && deltaEvent.Delta.TryPickText(out var textDelta)`. When it is true, read `textDelta.Text`.

**6. Why does Go event handling use two type switches?**
The first, on `event.AsAny().(type)`, identifies the event, such as `anthropic.BetaRawContentBlockDeltaEvent` or `anthropic.BetaRawMessageStopEvent`, which ends a message. The second, on `Delta.AsAny().(type)`, identifies what a delta event carries: `anthropic.BetaTextDelta` exposes `.Text`, and `anthropic.BetaInputJSONDelta` exposes `.PartialJSON`.